A developer who wants a third-party company's tools available to Claude begins by reading the documentation for the chosen server. Next comes confirming that the authentication credentials the server needs are in hand. Last, the developer follows the connection instructions that the company supplies for that server. This three-step sequence is how a remote MCP server is connected for use with the Claude API's MCP connector.